`uv run deploy starter` is the command that puts a participant's agent on Claude Managed Agents in Anthropic's StockPilot workshop.

```bash
uv run deploy starter
```

It uploads 5 data CSV files, the legacy tool module and 5 skills, then creates or updates the agent and its environment. The whole step takes about 20 seconds and ends by printing a Console URL. What it pushes comes from `agents/starter/agent.py`; the original agent in `agents/before/` is read-only.